**Design note: dividing a sales proposal among Claude Managed Agents specialists**

*Problem.* In the Claude Cookbook multiagent recipe (May 3, 2026), reps at the fictional company Northstar build each proposal by hand. They research the prospect's segment, select case studies and work out pricing. The three steps rely on the web, a library of customer stories and an internal rules sheet, and each calls for its own kind of judgment. Work with that structure suits the multi-agent coordinator pattern in the Claude Managed Agents beta, where a coordinator agent delegates to specialist subagents.

*One role per subagent.* The team shares no common prompt. The researcher, the case-study picker and the pricing modeler each receive a separate system prompt, a separate output shape, and just the tools needed for that role.

*Telling agents where data lives.* The two specialists that read files find them through paths written into their system prompts. The picker's prompt opens with:

```
The case study library is in /mnt/user-data/case_studies/. Each file is one customer story.
```

The modeler's prompt opens with:

```
Pricing rules are in /mnt/user-data/pricing_rules.md.
```

Neither prompt names the other role's files, and the researcher's prompt names no path, since its material comes from web search.

*Why scope tools by role.* The recipe gives two reasons. First, the pricer is meant to work from the rules file and the seat count, and scoping stops it from importing a competitor's figure found online. Second, the coordinator does not have to hold the whole case-study library in its context. The demonstration library has seven short files, but Northstar's reps are described as choosing from a few hundred, and the picker reduces them to two matches with a reason for each.